Claude Code mods are not sandboxed. Anthropic states this in its changelog and advises users to install mods only from sources they trust. Mods are small TypeScript functions that hook into actions like calling a tool, asking for permission, or drawing part of the screen, and they run before, after, or instead of those actions.